**Our cleanup script retires old Claude Managed Agents agents, and I'd like it to log when each was retired. Does Ruby give me a timestamp back?**

Yes. The operation is called archiving, and the Ruby SDK method is `client.beta.agents.archive`, which takes the agent's ID. Its return value includes `archived_at`, a timestamp you can format with `.iso8601` for your log line:

```ruby
archived = client.beta.agents.archive(agent.id)
puts "Archived at: #{archived.archived_at.iso8601}"
```

Only the ID is passed. That differs from `client.beta.agents.update`, which is also given `version:`. In a cleanup script, substitute the stored agent ID for `agent.id`, since agents are persistent objects that you reference by the ID saved at creation.